**Running the backup commands for a self-hosted Claude Managed Agents upgrade**

Before an operator can take the backup that goes with an upgrade of self-hosted Claude Managed Agents, the upgrade machine must have the encryption tool that the backup commands depend on. It must also hold the new release itself, which arrives as a `.tar.gz` archive. The encryption tool is `age`, and the version to use is 1.4.0 or anything newer.